`stop_reason` gives no warning of a capitalization mismatch in structured outputs on Claude Mythos Preview or models numbered 5.5 and lower. Consider this schema:

```json
{
  "type": "string",
  "enum": ["Conversation Topic 1", "Conversation Topic 2", "Conversation topic 3"]
}
```

Claude might return `"Conversation Topic 3"` with a capital "T", a string that the enum doesn't contain in that exact form. The response completes normally, without an error or a special stop reason. Such differences typically land on the first letter of a word that follows a space.